# Worked example: a counterparty refuses consent

An in-house attorney is using the integration-management skill from Anthropic's corporate-legal plugin (claude-for-legal repository) to track consents after a deal has closed. One counterparty refuses. The attorney runs Mode 4 (Update), which accepts either a change stated by the attorney or an uploaded status document:

```
/corporate-legal:integration-management --update [--deal [code]]
```

Here the attorney states the change directly: "[Counterparty] refused consent. Flag it and note we need outside counsel on whether this triggers a PA indemnification claim." PA means the purchase agreement.

**What the skill has Claude do.** Claude changes the tracker entry for that counterparty, recalculates whatever downstream status depends on it, and shows the result. The same recalculation works in the favorable case too: once all tier 1 consents, those named in the PA schedule, are obtained, the PA obligation is flagged as met.

**What the attorney sees.** The summary reports how many items were updated, lists each change as old status → new status, and raises new flags, such as:

```
New flags:
  CON-007 [Counterparty]: refused — PA obligation may be unmet. Consider:
  outside counsel review of indemnification claim. ⚠️
```

**Where the skill stops.** The flag says the obligation may be unmet and suggests considering a review. It is not advice. The skill does not advise on indemnification claims or PA breach; after a refusal or a missed deadline, analyzing the consequences is the attorney's call. Drafting is also outside its role: consent request letters and novation agreements are, according to the skill, produced by the written-consent skill or by outside counsel.